**When an MCP working group is formed**

A working group is the kind of group in the Model Context Protocol (MCP) project that builds a concrete solution. One is formed when a widely acknowledged problem needs coordinated work. Both parts of that condition matter: the problem is broadly recognized, and solving it takes coordination. A working group is led by Leads and lasts until its deliverables are complete.